# Rollout checklist: adding Claude to the PR review loop

Use this list to bring Claude reviews to a repository's pull requests (PRs), starting with the quickest option and then extending it.

**Before turning anything on**
- [ ] `CLAUDE.md` is up to date.
- [ ] Subagents are defined.
- [ ] Skills exist, if the review passes have to enforce written policies.
- [ ] Branch protection requires a code owner's approval.

**Install the Claude integration**
- [ ] Ask an Owner of your Claude organization to enable the managed Code Review service and select the repositories. No other route gets reviews running faster. The alternative integration is the claude-code-action, which runs in your own CI.

**Extend to PRs that Claude opened**
- [ ] Set up the claude-code-action, since the loop in which Claude fixes review comments runs through it.
- [ ] Wrap that loop in a custom slash command so Claude can babysit a PR to merge. The command collects unresolved review comments and failing checks, deals with them and pushes fixes, until the PR is green and only code owner approval remains.

**Measure the result**

| Type | Metric | Data |
|---|---|---|
| Leading | Time to first review, which should drop to minutes | Stored directly on Git |
| Leading | Share of review comments resolved without a human touching the branch | Stored directly on Git |
| Lagging | Defects and vulnerabilities caught before merge, compared with those that escape to production | PR history and the incident tracker |